A build engineer, Sam, edited a hook in an isolated copy of the project that he had opened from the desktop app, yet the session did not use his edited version.

The copy is a git worktree, a separate directory with its own files and branch. In a worktree session started from the desktop app, Claude Code reads project configuration from the main checkout's root. That includes settings, hooks, skills, agents, commands and `.mcp.json` servers. Hook commands run in that folder too, and `${CLAUDE_PROJECT_DIR}` points at it. Sam therefore needs to make his change in the main checkout.

There are exceptions. Some desktop worktree sessions, such as an SSH session opened on a subfolder of the repository, read project configuration and run hook commands in the worktree instead. In those sessions `${CLAUDE_PROJECT_DIR}` points at the worktree.